# How maintainer membership works in MCP

The Model Context Protocol (MCP) project has three maintainer groups: Maintainers, who drive components such as SDKs and Working Groups; Core Maintainers, who drive the overall direction; and Lead Maintainers, who make final decisions. A place in any of these groups is granted on merit. A candidate first demonstrates expertise and alignment with MCP's direction.

Membership goes to an individual. It attaches to the person and not to the employer, so an engineer's role is not a seat held by the company that pays them. Membership also carries no term limit.

The absence of a term limit does not mean an absence of criteria for inactivity. The MCP Contributor Ladder, which is the canonical definition of each role, has an Advancement Process that sets inactivity criteria role by role. That same Advancement Process defines how nominations work, what sponsorship is required and how long review takes.

The project also names emeritus holders of its senior roles. Justin Spahr-Summers, a co-inventor of MCP, is Lead Maintainer Emeritus. Basil Hosmer, Che Liu and Nick Aldridge each hold the title Core Maintainer Emeritus.

For the people who serve as Maintainers now, and for the current Working Groups (the groups that develop concrete solutions for MCP), the place to look is `MAINTAINERS.md` in the `modelcontextprotocol/modelcontextprotocol` repository on GitHub.